**Reading Claude Desktop's `main.log`, I see "Keeping system proxy", "handing out no proxy" and "Skipping SOCKS proxy entry". What does each one tell me?**

All three describe how Claude Desktop on 3P (third-party inference) chose a proxy after asking the operating system:

* `Keeping system proxy`: the app reused the last proxy, because the OS answer was direct, SOCKS, or missing.
* A line containing `handing out no proxy`: the app did not hand a proxy to a local Code session.
* `Skipping SOCKS proxy entry`: the OS answered with a SOCKS proxy.

If new sessions keep reusing a proxy after the device has left that proxy's network, quit and reopen Claude Desktop to clear it.